**Q: I work in education and I'm curious whether any learning companies picked up Claude's tool use early on. What did they do with it?**

StudyFetch is one that Anthropic spotlighted in its May 30, 2024 announcement of tool use, the capability that lets Claude interact with external tools and APIs. StudyFetch, an AI-native learning platform, used it to power Spark.E, its personalized AI tutor. The tools it integrated did three jobs: tracking student progress, navigating course materials and lectures, and creating interactive user interfaces. Anthropic said that by integrating these tools, StudyFetch had created a more engaging educational environment for students globally.